Rosa maintains a tool for a regional theater that sends each new script submission to Claude in one long request. The request asks about casting size, set complexity, running time and audience fit all at once, and the answers feel thin on every point.

The pattern that fits her tool is a parallelization workflow, a way of building with Claude in three steps. First, she splits the single complex task into multiple specialized sub-tasks, one each for casting, sets, running time and audience. Second, she runs those sub-tasks in parallel, sending the requests simultaneously so that none waits for another. Third, she aggregates the results in a final step, passing the four analyses to Claude to be brought together. Split, run in parallel, aggregate: those three steps define the workflow.